**Q: Failures trace to one operator. Does Claude for Manufacturing's root-cause-capa skill write that person up as the cause?**

The skill says to name the pattern, not the person's competence. It contrasts two statements. "The operator misread the print" is a symptom. "Two revisions of the print were in circulation and the shop copy was not controlled" is a root cause, and the skill describes it as the same evidence read properly. In its clustering check, a grouping by operator points at training or a work-instruction gap and is to be handled with care. The skill's position is that an investigation terminating on a named individual has almost always stopped one question early.